**Q: Can someone show a full Python request where Claude Opus 5 both reasons and has a tool available?**

With the Anthropic Python SDK, define the tool as a dictionary with `name`, `description` and `input_schema`, then pass it in `tools`. Adaptive thinking lets Claude Opus 5 decide when and how much to reason, `"display": "summarized"` returns the reasoning text, and `effort` (inside `output_config`) controls the depth.

```python
import anthropic

client = anthropic.Anthropic()

weather_tool = {
    "name": "get_weather",
    "description": "Get the current weather for a city.",
    "input_schema": {
        "type": "object",
        "properties": {
            "city": {"type": "string", "description": "City name"}
        },
        "required": ["city"],
    },
}

response = client.messages.create(
    model="claude-opus-5",
    max_tokens=16000,
    thinking={"type": "adaptive", "display": "summarized"},
    output_config={"effort": "high"},
    tools=[weather_tool],
    messages=[
        {
            "role": "user",
            "content": "Plan a road trip out of San Francisco with two stops, "
                       "weighing weather and drive time.",
        }
    ],
)
```